**Can I generate both domain lists from one config array? I'd feed the same strings to the environment and to the web tools in Claude Managed Agents.**

Identical strings mean different things in the two lists, so a shared array will misbehave. In Managed Agents (beta), the environment's `allowed_hosts` is strict: `example.com` matches that exact host and misses `www.example.com`, while `*.example.com` matches every subdomain and misses the bare `example.com`. The `allowed_domains` list on `web_search` or `web_fetch` is broader. There, `example.com` covers the domain itself and all of its subdomains, and no other domain. If your generator starts from a tool entry such as `example.com`, it needs two `allowed_hosts` entries, the bare name and the wildcard, to give the environment the same reach.